**Environment settings that `--profile` sets aside**

`--profile` picks a named profile for one command of `ant`, the Claude API's CLI. While it is in use, requests ignore `ANTHROPIC_BASE_URL`, and they ignore any `Authorization` or `X-Api-Key` line in `ANTHROPIC_CUSTOM_HEADERS`, the variable for extra HTTP headers. The exception is when you pipe a key or token to the command. To route through a proxy or gateway, name it with `--base-url` or with the profile's `base_url`.